**Practice problems: bootstrapping CI access to a new Claude workspace**

These exercises cover Anthropic's Terraform provider on the Claude API. A *federation rule* is the Workload Identity Federation object that lets a CI job trade its identity token for an access token.

**1. A colleague wants one `terraform apply` to create a workspace and manage Managed Agents resources inside it. What goes wrong?**

The provider authenticates ahead of planning, and the credential decides the workspace, so one apply can't do both jobs. Split the work: configuration one makes the workspace and a federation rule for it, and configuration two runs under a credential for that workspace.

**2. How can configuration two refuse to run against the wrong workspace?**

Put `workspace_id` in its provider block. The provider then stops whenever the credential acts in a different workspace.

**3. Does that answer hold for an organization-scoped key?**

Not quite. For a personal or service account key scoped to the organization, `workspace_id` takes over from the credential and determines the workspace.

**4. Configuration one sets the rule's `oauth_scope` to `org:admin`. Is that valid?**

No. The API allows two values, `workspace:developer` and `workspace:inference`. Rules with other scopes, `org:admin` included, are managed in the Claude Console.

**5. The CI vendor's issuer serves many customers, and the API accepted a rule that matches only a branch. Is the rule safe?**

Acceptance proves little. The API blocks overly open rules on certain shared issuers, such as GitHub Actions and GitLab.com, and you shouldn't assume it does so elsewhere. Until the rule names your organization, project, or repository on that platform, tokens from every customer of the issuer would satisfy it.